The plan mode play in Anthropic's "The AI-native SDLC playbook" begins with an engineer opening a Claude Code session in plan mode. The engineer hands Claude intent.md (the captured idea) and spec.md (the requirements and design spec) and asks for an implementation plan that names the files that change, the order of the work and the tests that prove it. Next comes interrogation: what the change could break, which step is riskiest, and which options Claude chose not to take. Iteration continues until an engineer who never saw the conversation could implement the change from the plan alone.